After turning on tracing for the Claude API, the developer of a public-library recommendation kiosk opens a Claude Managed Agents trace and finds only half the picture. Server-side steps are there, but nothing shows the kiosk's own catalogue-search function or the calls leaving the app.

Those missing OpenTelemetry spans, the individual steps of a trace, come from the Anthropic SDK inside the application. The SDK emits the `anthropic.custom_tool_use` span and each request's CLIENT span, such as `anthropic.sessions.events.stream`, `anthropic.sessions.events.list` and `anthropic.sessions.events.send`. SDK tracing must be set up to get them.

The API emits a SERVER span of the same name as a child of each client span. With both SDK tracing and API tracing set up, the kiosk's developer sees a request's SDK and API spans in one trace.